**Variant `v1` in the support-desk as-tool run**

Variant `v1` in the single-agent-loop-kit's support-desk as-tool example run was the change that calls the `diagnostics` subagent as a tool, and it was compared with `baseline`. This was item 4 on the worklist, but on 2026-10-09 the person picked it as the session's one change ahead of items 1 to 3 (merging `orders` and `shipping`, folding `returns`, folding `account`). Those three were not started. The plan set the next variant as `v2`, to be compared with `v1`.